More room to reason comes at a price on Claude Haiku 4.5 and the other models that take a thinking budget: responses take longer, and the gains diminish as the budget rises. A sensible first value is about 1,024 tokens for a short task, or at least 16,000 for a complex one, revised once results come in. The number being tuned is `budget_tokens` in extended thinking, a deprecated Messages API feature.